**Q: What ships alongside the guide behind `/claude-api latency-optimize`? I thought it was one long document.**

The guide has four companions in the claude-api skill, all under `shared/latency-optimization/`: three reference files and one script.

- The levers reference describes each latency lever, meaning a change that may shorten the wait.
- The measuring reference covers what to log, percentiles, comparing two versions and the probe.
- The search reference handles many changes weighed against each other on an eval.
- `latency_probe.py` is the script that times one request shape without running the app.

The agent running the workflow opens each of these only when the job calls for it. The measuring reference, for example, comes into play once something is about to be timed.